Structured outputs is the Claude Platform feature that Anthropic recommends for getting JSON that follows a schema. On models that support it, the feature takes the place of consistency prompting techniques, such as describing a JSON format in the prompt or prefilling (writing the start of) the `Assistant` turn. The exception to this recommendation is a task that needs more flexibility than a schema allows.